The `speed: "fast"` setting requests fast mode in the Messages API, and a move to Claude Fable 5.2 handles it one of three ways. Keep it where the platform or hosting option lists fast mode for that model, and re-baseline cost against fast mode prices. Remove it on every other platform or hosting option and in Claude Managed Agents. Claude in Microsoft Foundry differs: remove the setting and send requests to a `claude-fable-5-2-fast` deployment.